# Questions about things you can't find in Code Review

Code Review is the Claude Code feature that reviews GitHub pull requests. These questions cover repositories missing during setup and findings missing from a diff.

**I'm an Owner setting up Code Review. Why isn't my repository in Add a repository?**
It may not have loaded, since the dialog fetches only part of a long list. Search for the name first. Claude Ship admins can hit the same case.

**The search found nothing. What next?**
Only repositories that the Claude GitHub App can access are listed. Click **Install GitHub App** and grant the app access to the repository.

**Where is Install GitHub App?**
With no repositories listed, it's a button in the dialog. In other cases, open the dialog's GitHub organization filter menu and look at the bottom.

**The Claude Code Review check run says issues were found. Why does my diff show no inline comments?**
Findings surface in other places too. In the **Checks** tab, select **Claude Code Review** and read the severity table, which gives each finding's file, line, and summary.

**Is a finding lost if GitHub rejected its inline comment?**
No. The severity table includes those findings.

**Can I see such findings next to the code?**
The **Files changed** tab shows an annotation on the lines concerned for a finding that has a line but wasn't posted as an inline comment.

**Is anything in the Conversation tab?**
Two things can be: a comment from Claude on a whole file, and an **Additional findings** heading in Claude's review body.